**The two parts of a prompt example**

An example in a Claude prompt consists of two parts. The first is a message that Claude might need to answer, and the second is the reply you'd want back. For an app on Claude Platform that drafts answers to coffee reviews, one example is a customer's review ("Great coffee, but it took nine days to get here.") paired with the reply that Sam, the company's roaster, posted ("Nine days is too long. Sorry. Glad the Kenya held up.").